The key tasks of the car insurance example, from Anthropic's Claude customer support agent guide, fall into four groups:

1. Greeting and general guidance: welcoming the customer and giving general information about the company and interaction.
2. Product information: explaining electric vehicle coverage, answering follow-up questions, and offering links to sources when appropriate.
3. Conversation management: staying on car insurance and redirecting off-topic questions.
4. Quote generation: collecting information, submitting it to the quote generation API, and presenting the quote.